**Policies that allow no exceptions**

Some rules have to hold every time, and written instructions alone cannot guarantee that in Claude Code. Such a rule needs a deterministic backstop: either a review pass at the pull request that checks the policy again, or a hook that blocks the offending action. The skill describing the policy still matters, since it raises the likelihood of compliance during coding, but a session is not compelled to follow it. This is why a skill is called advisory.